Greg runs a data-pipeline agent and wants an alert when loaded memory files alone take up too many tokens. He needs one specific row from the usage breakdown and currently grabs it by its position in the list.

The TypeScript Agent SDK, from v0.3.304, gives rows of `categories` in `SDKControlGetContextUsageResponse` an optional `id` for picking out a single row. The listed values are `system_prompt`, `system_tools`, `mcp_tools`, `mcp_instructions`, `mcp_tools_deferred`, `system_tools_deferred`, `custom_agents`, `memory_files`, `skills`, `messages`, `autocompact_buffer`, `compact_buffer` and `free_space`. Greg matches on `memory_files`. A later Claude Code version can send a value that his installed types don't list, so his code should treat an unrecognized `id` as absent.

```typescript
// q is the Query object that query() returned
const usage = await q.getContextUsage();
const row = usage.categories.find((c) => c.id === "memory_files");
console.log(row?.tokens);
```